A plant safety officer is reviewing whether technicians should get troubleshooting suggestions from Claude. His worry is that someone reads "check this part" and acts on it before reaching a hazard warning further down the reply.

The `breakdown-to-next-report` skill in Anthropic's Claude for Manufacturing plugin fixes the order. Its rule is that safety outranks the sequence: where a failure has a safety implication, that implication surfaces first, before any diagnosis. The instruction to Claude reads, "Never let a diagnosis suggestion precede a safety flag." In the skill's quick start, the safety step comes right after the event is captured (asset, time down, symptom, fault codes) and before the evidence is read or causes are ranked: "SAFETY FIRST. Any safety implication surfaces before any diagnosis. Always".